**I assumed that since the Claude API caches things for strict tool calls, it must be keeping my whole conversation around too. Is that right?**

No. With strict tool use (`strict: true` on a tool definition), the thing that gets cached is the tool schema, for up to 24 hours since last use. Your prompts and Claude's responses are not retained beyond the API response.

There are exceptions to that default. Retention can still apply when the model you call has its own data retention requirements, or when it is needed to comply with law or to combat misuse. Check whether the model you plan to use carries such requirements, since those depend on the model rather than on strict mode.